**Are Anthropic's 80-something-percent caching savings actual runs or estimates, and on which models?**

Both kinds exist, all from one 20-issue triage job:

| Model | Without caching | With caching | Saving |
| --- | --- | --- | --- |
| Claude Sonnet 5 | $3.36 USD | $0.57 USD | 83% |
| Claude Opus 5.5, `medium` effort | $6.93 USD | $1.02 USD | 85% |
| Claude Sonnet 5.5 | $3.70 USD | $0.51 USD | 86% |

Costs are averages per session. The Claude Sonnet 5 row is a direct comparison: three runs with prompt caching off and three with it on, on August 19, 2026. The two 5.5 rows are calculated. Anthropic took the recorded token counts of sessions that used the 5-minute cache with no pauses and re-priced every input token at the regular input price.